**Signal versus kill for a per-session container**

A signal such as SIGTERM is the correct way to end a Claude Managed Agents (beta) self-hosted per-session container ahead of time, provided the entrypoint converts it into cancellation of the `EnvironmentWorker`. A cancelled worker still uploads the memory files that the agent changed. A killed worker runs no teardown, so that upload never happens. The worker registers no signal handlers of its own, which leaves the conversion to the entrypoint code.